"Advisor" is the Claude Managed Agents (beta) term for a second model that supplies strategic guidance while a turn is still in progress. The caller is the session's primary thread, the main event stream of the agent that the session runs. That thread consults the advisor mid-turn for three typical kinds of help: planning an approach, getting unstuck, and reviewing work before the agent finishes. The advisor model is named in the `advisor` member of the agent's `multiagent` block.